**Q: What's the simplest way to ask Claude about a document, without building any retrieval system?**

Extract all the text from the document and put it into a single prompt, along with an instruction. For a financial report, the prompt can wrap the text in `financial_document` tags:

```
Answer the user's question about the financial document.

<financial_document>
...full text of the report...
</financial_document>
```

This is the straightforward alternative to Retrieval Augmented Generation (RAG), which splits documents into chunks and sends only the relevant ones. The single-prompt method sometimes works fine, but it has serious limitations. Very long documents won't fit within hard token limits, Claude becomes less effective with extremely long prompts, and larger prompts cost more and take longer to process.